A homework-feedback tool sorts each Claude reply by how it ended and reports any ending it doesn't recognize as an error. Since its calls were moved from `client.completions.create()` to `client.messages.create()` for 1.x of the `anthropic` Python SDK, perfectly complete replies are being reported.

The check is missing a value. The `stop_reason` field records why generation ended. Two values carry over from Text Completions: `"stop_sequence"` and `"max_tokens"`. Messages adds `"end_turn"`, the new value for a normal completion.

```python
if message.stop_reason == "end_turn":
    status = "complete"
elif message.stop_reason == "stop_sequence":
    status = "reached a stop sequence"
elif message.stop_reason == "max_tokens":
    status = "reached the token limit"
```

The existing branches for the two carried-over values can remain, and the tool only needs to start treating `"end_turn"` as success.